**Overriding `close()` on my Claude browser toolset subclass. Habit says clean up my own resources, then call the parent. Same here?**

Reverse that order. A driver that extends `BetaAbstractBrowserToolset20260801` (beta, Python and TypeScript SDKs) calls the parent's `close()` first, so that no call is still using the browser when it shuts down. Your backend, the wrapper around your browser automation library, is closed afterward.

```python
def close(self) -> None:
    super().close()
    if not self.backend.closed:
        self.backend.close()
```

```typescript
override async close(): Promise<void> {
  await super.close();
  if (!this.backend.closed) {
    await this.backend.close();
  }
}
```

In TypeScript the parent call is awaited before the backend is touched.